**Faster lookups for IMAP operations in the email-agent demo**

IMAP operations such as starring, archiving and marking as read use the UID that the mail server gives a message, and the email-agent demo stores that UID in its `emails` table. Lookups for these operations perform better because the SQLite database of this demo, from the anthropics/claude-agent-sdk-demos repository, has an index on the column that holds the UID, `imap_uid`.